**Q: People will be mid-conversation with Claude in Slack when my pipeline updates the plugins on our Claude Tag Bundle. Could they notice?**

They could. Updating a Bundle's plugins can end a running session in a channel that uses the Bundle and start a new one in its place, which interrupts whatever work was underway.

There's a second effect to weigh: added plugins run code. Their hooks and MCP servers run in the sessions that use the Bundle, the object that gives Claude tools in the Slack channels and workspaces it's attached to. Review a plugin before adding it, and think about when the update goes out. This applies to the Claude Tag API, in beta for Claude Enterprise organizations only.